While working with Claude on a supplier comparison, an office manager realizes that two quotes won't arrive until the afternoon. Her habit is to set a phone alarm, reopen the work, and explain again what to look for.

Claude Desktop on third-party (3P) has reminders for this, in version 20.12914.0 or later. In a task in the Claude tab, she can ask Claude to remind her of something or to check on something later, for example, "Check for the two quotes again at 3:00 PM." At the set time, Claude Desktop sends the reminder into the same task, and Claude goes on working there even if she is away.

Claude can also set a reminder for itself, for example to look again at work that's under way. If the app is closed at the set time, the reminder is sent the next time it opens.